**I'd like to assemble a whole Claude request as one object in Ruby, then send it later. Is there something for that, or am I stuck with keyword arguments at the call site?**

The Anthropic Ruby SDK has Params classes for this. Build an `Anthropic::MessageCreateParams` holding the full set of request parameters, then splat it into the call with `**`:

```ruby
anthropic = Anthropic::Client.new
params = Anthropic::MessageCreateParams.new(
  max_tokens: 1024,
  messages: [Anthropic::MessageParam.new(role: "user", content: "Hello, Claude")],
  model: Anthropic::Model::CLAUDE_OPUS_5_6
)
anthropic.messages.create(**params)
```

This is equivalent to passing `max_tokens`, `messages`, and `model` straight to `anthropic.messages.create`.